**`/model` and its Claude Tag counterpart**

Claude Code's `/model` command is one of the local settings that has a counterpart in Claude Tag, Anthropic's Slack app. In Claude Tag an admin sets a default model for each channel. That default isn't the only option for a given conversation, because a user can switch models within a Slack thread.